**First request of my conversation: `diagnostics` came back `null` and cache reads are 0. Broken?**

No, that is the expected result for an opening turn with Claude's cache diagnostics, the Messages API feature that compares a request with the previous one to explain prompt cache misses. On turn one you opt in like this (Python SDK argument):

```python
diagnostics={"previous_message_id": None}
```

That sends `previous_message_id: null`, so there is no earlier request to compare, and the response's `diagnostics` is always `null`. A zero in `usage.cache_read_input_tokens` is also normal here, since this request is writing the cache and not reading from it. There is nothing to troubleshoot. Pass this response's `id` as `previous_message_id` on the next turn to get a real comparison.